# Exercises: predict who is billed

Assume you operate an app that uses Linked billing in Claude Platform OAuth (beta). A linked customer has an OAuth access token that can bill only that customer, and `ANTHROPIC_API_KEY` is set in the same process. State the outcome of each Claude API request before reading the answer.

**Exercise 1.** A client attaches both the key and the customer's token to a request that isn't for the Models endpoints.

*Answer:* The key wins. The API authenticates with it, and the request isn't limited to the customer.

**Exercise 2.** The same client attaches both credentials to a request for a Models endpoint.

*Answer:* The request can be refused. The Models endpoints are the one exception to the key winning.

**Exercise 3.** A request goes out with the key. It carries the `anthropic-user-profile-id` header and no billing policy.

*Answer:* Anthropic bills you, the operator. The header alone doesn't move the charge to the customer.

**Exercise 4.** A request goes out with the key, with neither the header nor `bill_to: "user_profile"`.

*Answer:* Anthropic bills you again.

**Exercise 5.** A request goes out with the key. It carries the `anthropic-user-profile-id` header, `billing_policy` with `bill_to: "user_profile"`, and the `user-profiles-billing-2026-10-01` beta header.

*Answer:* It fails, or it bills the customer that the header names. These three parts form the guard for any process where an API key might sit beside a customer's token, and each request from that process should include them. Success isn't promised under the guard, so code must be ready for the request to fail.